Onboarding a team whose GitHub Actions workflows should reach the Claude API with no stored credential takes a workspace, a developer-role service account in it, an issuer and a rule. A worked version lives in the `anthropics/terraform-provider-anthropic` repository under the name `organization/federated-ci`. Anthropic's adapted form of it relies on the Anthropic Terraform provider's default block, which is why you run `ant auth login --profile admin --scope org:admin` first and apply afterward.